Wedding planners use a C# app in which Claude searches venues, florists and caterers through separate tool servers. Different contractors named those servers, some with dots and spaces, and the maintainer can't tell which names will survive a move to Claude Opus 5.6.

These servers are reached through the MCP connector, and Claude Opus 5.6 rejects some server names. Short names of ASCII letters, digits, hyphens and underscores are safe. For any other name, the check is a test request to Claude Opus 5.6. If the name fails, the 400 error spells out the naming rules.

For new conversations, a rejected server gets renamed in two places: `mcp_servers` and `tools`. In C# these are `McpServers` and `Tools`. Go uses `MCPServers` and `Tools`, while Java and PHP write `mcpServers`. Conversations already under way need one more rename, in the `mcp_tool_use` blocks that are sent back.